**List Bundles (Claude Tag API, beta)**

```
GET /v1/organizations/claude_tag/bundles
```

List Bundles returns the organization's Claude Tag Bundles, sorted newest first by `created_at`. A Bundle is an object that can hold Plugins, GitHub repository access, credentials and domains. The listing has one exclusion: a Bundle that Claude Tag manages for itself does not appear in the results.